**Two checks when an Anthropic Java client ignores its tracing environment**

An OpenTelemetry environment variable is set, yet the Anthropic Java SDK client behaves as though it were not. One possible cause is a system property, because `anthropic.openTelemetry`, `anthropic.openTelemetryTracesContentMode` and `anthropic.openTelemetryTracesMaxContentBytes` override the environment. The other is how the client was constructed, since environment variables are read only by a client built with `fromEnv()`.

```java
var client = AnthropicOkHttpClient.builder().fromEnv().build();
```